A product manager has a completed legal review in hand and asks counsel whether further analysis is needed before shipping. Counsel checks the `feature-risk-assessment` skill in Anthropic's Product Counsel plugin (`product-legal`, in the `claude-for-legal` repository), which lists five triggers for a deeper assessment:

1. The launch review found a novel pattern that is not in the calibration table, the plugin's record of what this company blocks and what it waves through.
2. The launch review found something in the "usually blocks" category.
3. The GC (general counsel) or leadership asked "what's the risk here" and wants more than a one-liner.
4. The feature is in an area with active regulatory attention: AI, children, biometric or health.
5. Someone outside legal is worried and a structured answer would help.

If none applies, the launch review is enough. The skill adds: "Don't generate paperwork for its own sake."